**Reading a logged request to `claude.googleapis.com`**

Imagine a logged URL whose tail is `.../invoke/v1/messages`, which is a Claude API path, and which has your workspace ID in it. Look at the host next. Seeing `claude.googleapis.com` there tells you that the call goes to Claude Models on Google Cloud (Anthropic managed), not to the Google managed offering, whose requests go to Agent Platform hosts.